**How did Deel fare with micro1's AI interviewer?**

Deel is a customer of micro1, the recruiting company that uses Claude for AI technical interviews. According to Anthropic's micro1 case study, 85% of Deel's candidates used AI for take-home tests. micro1's AI interviewer raised Deel's human interview pass rate from 10% to 50%. The case study says this improvement helped Deel cut recruitment costs by over 80% while also improving candidate quality.